**`type: custom` in a `--tool` flag**

`type: custom` declares a custom tool when you run `ant beta:agents create`, the beta command in Anthropic's `ant` CLI for creating a Managed Agents agent. The tool gets a `--tool` flag to itself, and the value carries four keys: `type`, `name`, `description` and `input_schema`.

```sh
--tool '{type: custom, name: search_docs, description: Search the docs, input_schema: {type: object, properties: {query: {type: string}}}}'
```

The value above is relaxed YAML, so its keys are unquoted. Strict JSON is accepted too. This `input_schema` describes an object with one string property, `query`.